**`setup.sh` in the Sentry triage quickstart**

`agents/setup.sh` provisions the Sentry triage quickstart for Claude Managed Agents in anthropics/claude-quickstarts. It first records the two non-secret slugs, organization and project, in the ignored file `sentry-config.json`. It then runs `ant apply` on three files:

- `agents/sentry-triage.md`, the agent, whose frontmatter is the configuration and whose prose is the system prompt
- `environments/sentry-triage.yaml`, the environment
- `vaults/sentry-triage.yaml`, the vault

`ant apply` never touches a secret, so `setup.sh` goes on to run `oauth_setup.py`, which creates the Sentry credential.